# Decision guide: giving Claude Cowork access to your information

In Claude Cowork, the right route depends on where the information lives. There are three: a working folder on your computer, a connector (a link into an app you already use), and Claude in Chrome.

**Is it a document you want built or revised?** Use the working folder. Claude edits files there directly. Cloud files reached through a connector behave differently, and what Claude can do with them depends on the connector.

**Is it in email or on your calendar?** Connect Gmail, or Outlook via M365. These suit pulling context out of meetings, drafting follow-ups and finding past threads.

**Is it in team conversations?** Connect Slack, or Teams via M365, so that Claude can search channel history and synthesize what your team has said.

**Is it a document stored in the cloud and not on your machine?** Connect cloud storage: SharePoint or OneDrive via Microsoft 365, Google Drive, or Box.

**Is it in a CRM or project tracker?** Notion, HubSpot, Salesforce, Asana and Linear are among the options. Choose according to what your team uses and where your real data lives.

**Is it in a tool with no connector?** An internal dashboard, a vendor portal or a web app behind a login is still within reach through Claude in Chrome, a browser extension with which Claude reads and interacts with pages directly. Some enterprise plans may not offer it.

If you are connecting only one app to begin with, email and cloud storage are the highest-value first connectors for many users.